**Briefing: the Cerebrium Skills plugin**

Cerebrium Skills is a plugin in the Claude marketplace, listed at claude.com/marketplace/plugins/cerebrium-skills. It provides the official Cerebrium agent skills together with a hosted docs MCP, where MCP stands for Model Context Protocol. The listing page carries an "Add to Claude" link that opens in a new tab.

*Purpose.* The listing describes the plugin as a way to "deploy and operate real-time AI workloads on serverless GPU and CPU." That wording covers two stages of work, getting a workload deployed and operating it afterward, and two kinds of serverless compute, GPU and CPU. Four endpoint types are named for these workloads: REST, streaming, WebSocket and async.

*Guidance.* According to the listing, the plugin comes with verified guidance on three subjects. The first is the cerebrium.toml file, the second is hardware, and the third is autoscaling. The word "verified" is the listing's own description of that guidance.

*Contents.* Two components appear under the heading "What's included." One is Cerebrium Docs, which connects to cerebrium.ai. The other is a skill whose name is the single lowercase word "cerebrium." The names are close enough to confuse, so it helps to keep them apart: Cerebrium Skills is the plugin as a whole, while Cerebrium Docs and cerebrium are the two items inside it.